**`RejectedExecutionException` on client close (Anthropic Java SDK)**

`RejectedExecutionException` is the failure that an async call receives when the Anthropic Java SDK client is closed while the call is still in flight. Version 3.12.0 (2026-11-20) introduced this shutdown behavior. The same release moved async requests to a dedicated pool of up to 64 threads and added the `completionExecutor` option, which lets an application supply its own executor.